**Q: Something else on my machine already uses 8787. For the copilot-kit-ag-ui finance assistant in dev, setting `PORT` is all I need, correct?**

Not in dev; a second change is required. Setting `PORT` moves the server of this anthropics/claude-quickstarts demo, but the proxy target in `web/vite.config.ts` points at :8787, and you have to update it as well. That proxy is how the Vite development server passes chat requests to the server, so the two values need to agree.

A conflict on the web side behaves differently. Vite chooses the next free port without any configuration. The catch is that the printed URL then changes, so open the address that `npm run dev` prints instead of the usual http://localhost:5173.